**Decision guide: our code sends a June-dated header, so does it have to change?**

An application that retries refused Messages API requests on a second model may already use fallback credit, the beta feature that bills such a retry as if the conversation had been on the second model from the start. Its enabling headers form two families, `fallback-credit-` and `server-side-fallback-`, and each family has a `2026-06-01` and a `2026-07-01` version. The guide below starts from what the code sends today.

**It sends `fallback-credit-2026-06-01`.** The header requirement is met. Every platform that supports fallback credit lists this value as an alternative to `fallback-credit-2026-07-01`.

**It sends `server-side-fallback-2026-06-01` to Microsoft Foundry or the Claude API.** The requirement is met here too. Those two have identical options: either date of either family. Claude Platform on AWS and Claude Models on Google Cloud (Anthropic managed) list the same four.

**It sends `server-side-fallback-2026-06-01` to Amazon Bedrock, Amazon Bedrock (bedrock-runtime) or Claude Models on Google Cloud (Google managed).** Change it. Moving to `server-side-fallback-2026-07-01` does not help, because the family is the issue and the date is not. These three platforms list only `fallback-credit-2026-07-01` and `fallback-credit-2026-06-01`. On Amazon Bedrock and Google managed, the credit token is also bound to the caller identity, since there are no workspaces.

**It sends several of the four at once.** Only one is needed. The values are alternatives, so a single header that is valid for the serving platform is sufficient.

**It is new code with a hand-written retry.** Send `fallback-credit-2026-07-01` on the first request and on the retry, and put the refusal's `fallback_credit_token` on the retry.